**Stage 0: the no-tools baseline**

Stage 0 of the agent-sdk-workshop guided demo is a Python Claude Agent SDK agent running `claude-sonnet-4-6` with a good system prompt and no tools. It has no ability to look anything up. Asked for a company briefing, it writes something articulate and well structured that is probably wrong, vague, or hedged with phrases like "as of my training data." It knows how to write a briefing but has nothing recent to include. A follow-up such as "what was their Q4 revenue specifically?" is one it cannot answer with confidence.